**Q: Our Claude plugin marketplace syncs from GitLab, and a file got committed that shouldn't have been. I fixed the repo and synced, but the old version is still in the version history. How do I clear it?**

A sync saves a changed plugin as a new version and keeps the earlier ones. To clear the file from all versions in a GitHub- or GitLab-synced organization marketplace (Claude Team and Enterprise plans):

1. Remove the plugin's entry from `marketplace.json` and sync.
2. Confirm that it's gone from the "Inventory" tab in Organization settings > Plugins & skills.
3. Add the fixed plugin back and sync again.

If it's the marketplace's only plugin, that first sync removes nothing. Select "Delete source" instead, connect the fixed repository and set access again. Change any exposed password or key first.